**Showing the model its remaining tokens helps it plan, doesn't it?**

*We inject a countdown every turn so Claude Fable 5 can pace itself. I assumed that was good practice.*

It can work against you. In very long sessions, Claude Fable 5 occasionally proposes starting a new session, offers to summarize and hand off, or cuts its own work short. The most common trigger is a remaining-token countdown displayed by the harness, meaning the code that runs the agent. Where possible, keep explicit context-budget counts out of what the model sees. If your harness has to show them, a reassurance helps:

```text
You have ample context remaining. Do not stop, summarize, or suggest a new session on account of context limits. Continue the work.
```